**I assumed every tool in the Claude Messages API works the same way: Claude asks, I execute, I reply. Is that true for web search too?**

No. The Claude Messages API distinguishes two types of tools, client tools and server tools. The loop you describe belongs to client tools: the model returns a `tool_use` content block, you run the tool with the input it produced, and you can return the output in a `tool_result` content block. Server tools are a separate category, and the web search tool is one of them. Each server tool has its own behavior, so don't assume the client-tool round trip carries over. Check the documentation for the individual server tool you plan to use before writing code around it.